**Q: My understanding is that a service account's token can still modify telemetry destinations in the Claude Console, even though API keys can't. Is that right?**

Yes, with one condition: it has to be the service account's admin token, identified as `org:admin`. Anthropic's Claude changelog entry of December 16, 2026 lists that token as a way to add, change or delete a telemetry destination. Console API keys, including Admin API keys, cannot perform those three operations and are limited to viewing and testing. The same entry names two other routes for making changes, which are OpenTelemetry settings in the Console and signing in to the ant CLI, a command-line tool, as an admin.